**Q: To get current information with citations out of Claude, do I need my own search backend and a second request to feed results in?**

Neither is needed. Web search is a server tool, meaning Anthropic runs it on its own infrastructure. You list it in `tools` by type and name, as in this Anthropic Python SDK request to `claude-opus-5-6`:

```python
client = anthropic.Anthropic()
response = client.messages.create(
    model="claude-opus-5-6",
    max_tokens=4096,
    tools=[{"type": "web_search_20260209", "name": "web_search"}],
    messages=[{"role": "user", "content": "Any recent news on deep-sea exploration?"}],
)
print(response.content)
```

Claude runs the search, and the cited results come back in that same response. The caveat is mixed calls: if Claude calls `web_search` in the same group of parallel tool calls as a client tool (one your application runs), direct delivery of the results no longer applies.